**Pairing session transcript: filling in the last step of a webhook worker**

Lena and Tomás are building a webhook-triggered self-hosted worker for Claude Managed Agents (beta) with the Python SDK, FastAPI and uvicorn.

**Tomás:** Where are we in the setup?

**Lena:** Two of three steps are finished. The Claude Console has our endpoint subscribed to `session.status_run_started`, and the webhook signing key is exported on the handler host. What remains is the handler that starts the worker on that event.

**Tomás:** What does it do once the event is verified?

**Lena:** It drains the environment's work queue, like this.

```python
async for work in client.beta.environments.work.poller(
    environment_id=environment_id,
    environment_key=environment_key,
    block_ms=None,
    reclaim_older_than_ms=2000,
    drain=True,
    auto_stop=False,
):
    await client.beta.environments.work.worker(workdir="/workspace").handle_item(
        work_id=work.id,
        environment_id=environment_id,
        session_id=work.data.id,
        environment_key=environment_key,
        work_secret=work.secret,
    )
```

**Tomás:** I would have written `session_id=work.id`.

**Lena:** That is the work item's ID, and it belongs in `work_id`. The session ID is `work.data.id`. The third value taken from the item is `work.secret`, for `work_secret`. Notice too that `handle_item()` is called on the object that `worker(workdir="/workspace")` returns.

**Tomás:** We also wrote `shutdown()`, which cancels the running tasks. Who calls it?

**Lena:** The host's shutdown hook awaits it. For us that's the code after `yield` in the FastAPI lifespan, and uvicorn runs it on SIGTERM.

**Tomás:** Immediately?

**Lena:** No. uvicorn waits for open requests to finish first, and our handler's request stays open while queued work runs. We'll start uvicorn with `--timeout-graceful-shutdown` to cap that wait.